A startup's revenue operations analyst notices that the only sales call transcripts on file are more than a year old. He wonders whether brand discovery will ignore calls entirely, and what happens to decks already marked deprecated.

Tribe AI's Brand Voice plugin for Claude Cowork settles both in its discover-brand source ranking. OPERATIONAL (templates, playbooks), CONVERSATIONAL (calls, Slack threads) and CONTEXTUAL (background material) sources older than 12 months are excluded from deep fetch, the stage where content is fully retrieved and analyzed. There is one exception: if zero sources in a category fall within the 12-month window, the single most recent one from that category is included and flagged as potentially stale. If none of his conversational material is newer, only the latest item goes through. STALE sources, such as deprecated decks, are excluded from deep fetch entirely and appear in the discovery report for reference only.